A sports-statistics site replaced `docker run` with its own container launcher for an agent that compiles match reports. The quickest way to get it working was to copy the launch script's entire environment into each container, and that version is about to ship.

That copy includes `ANTHROPIC_ENVIRONMENT_KEY`, which the `ant beta:worker poll --on-work` poller sets for the script. In Claude Managed Agents self-hosted sandboxes (beta, header `managed-agents-2026-04-01`), this environment key gives access to every session in the environment. The agent's commands can read the environment variables of the worker in the sandbox, so the key must remain on the host.

The worker doesn't need it. It authenticates with the work item's secret, which Anthropic issues for that session. The launcher should pass just five variables: `ANTHROPIC_SESSION_ID`, `ANTHROPIC_WORK_ID`, `ANTHROPIC_ENVIRONMENT_ID`, `ANTHROPIC_BASE_URL` and `ANTHROPIC_WORK_SECRET`.